An IT engineer at a logistics firm maintains a script that runs whenever an employee reports a stolen phone. One step is still manual: somebody opens Claude's settings and ends that employee's sessions by hand. The firm is on Claude Enterprise, where the Admin API offers this action in beta, so the step can go into the script.

First, the organization's Primary Owner creates an API key with the `write:members` scope. The script then uses that key to call:

```
POST /v1/organizations/users/{user_id}/sign_out
```

Here `{user_id}` stands for the member being signed out. The call signs the member out everywhere, ending their sessions on every device without removing them from the organization. This API route is for Claude Enterprise. The member can sign in again right after, so blocking them also takes removal from the organization or the identity provider.